**Routing Claude request spans away from the registered provider**

An application may want its Claude request spans handled by a different OpenTelemetry tracer provider (the object that creates spans and hands them to an exporter) than the one it registered. The Anthropic SDK lets a client name that provider explicitly. This Python client does so and also includes prompts and responses, using a content setting nested inside `traces`:

```python
client = Anthropic(
    open_telemetry={
        "tracer_provider": provider,
        "traces": {"content_mode": "content"},
    }
)
```

Supplying options this way overrides the SDK's tracing environment variables. The option responsible for the routing is `tracer_provider`.